**Choosing the workspace for a Messages API request by credential type**

*Our services use a mix of federation tokens and API keys. Is there one setting that routes all of them to the workspace where we offer Enterprise Frontier Safeguards?*

The method depends on the kind of credential:

- **Workload Identity Federation token:** If your federation rule covers more than one workspace, set `workspace_id` in the federation token exchange.
- **A credential for more than one workspace:** Choose the workspace with the `anthropic-workspace-id` header.
- **A Developer API key for one workspace:** The key's scope sets the workspace.

Go through each service and apply the matching rule. A Messages API request uses the workspace that its credential acts on, and a request through the wrong workspace can succeed without Enterprise Frontier Safeguards (EFS).